Naming a custom tool `browser` causes a Claude API request to be rejected when the request also declares `browser_toolset_20260801`. The same conflict arises between a tool called `computer` and `computer_toolset_20260801`. Listing either client toolset twice fails too, and all three cases yield `invalid_request_error`. Offering computer use and browser use at once is permitted: declare one entry for each toolset.